**Error: `the sandbox could not be rebuilt to keep shell commands out of this folder`**

`reloadPlugins()` in the TypeScript Agent SDK rejects with this message when sandboxing is on and Claude Code fails to rebuild the sandbox configuration. The rebuild happens when folders are added through the `addPlugins` option, and its purpose is to stop sandboxed shell commands from writing to those folders. After the error, none of the folders are added and the earlier plugins remain. Verify that your sandbox settings still form a valid configuration. `addPlugins` requires Agent SDK v0.3.301 or later and Claude Code v2.1.301 or later.